**Instructions that hold from this turn onward**

Some guidance should carry system-level authority and stay in force for the rest of a session. Claude Managed Agents, a beta feature, lets you add such privileged context after a session has begun, provided the agent's model supports mid-conversation system messages. Once sent, the context covers the accompanying turn and every subsequent one, so it does not need repeating each turn. The event that delivers it is `system.message`.